A mobile client for a gardening-advice agent is getting rejected requests, and the backend developer can't find the reason in the server log. She has started asking testers to send screenshots of the error text.

By default, a self-hosted Claude Managed Agents server leaves the error messages of `4xx` and `5xx` responses out of its log. The setting `logging.errors` controls this, and its default is `false`. Turning it on adds those messages:

```yaml
logging:
  errors: true
```

`CMA_LOGGING__ERRORS` is the corresponding environment variable. One consequence deserves a look before she enables it: an error message can quote a value that the client sent, so client data can end up in the log. The change in the settings file takes effect after she restarts the servers.